**Q: I'm new to this. When the Claude Security plugin audits config options, what makes it treat two options as related?**

A: The plugin's configuration interaction audit (stage 3 of its attack-surface-analysis skill in Claude Code) builds an interaction map, and two options are connected on that map only where the code connects them. Five kinds of link count:

- A predicate references both options.
- A normalization write lets one option's value rewrite the other's.
- A read site of one option is reachable only under a value of the other.
- The options share an enforcement point (where a security check executes) or a protected resource.
- One logical setting is writable from multiple sources through precedence.